**My understanding is that neimo., the k-ID plugin for Claude, draws on a curated legal knowledge base instead of whatever the model happens to remember. Correct?**

Yes, that matches its Claude marketplace listing. The listing describes the answers from neimo. as "grounded in a structured knowledge base maintained by k-ID's legal team rather than generated from model memory." Two details in that description are worth separating. The knowledge base is structured, and the people who maintain it are k-ID's legal team. neimo. is k-ID's regulatory research assistant for children's digital safety, and according to the listing this grounding applies to its answers on age thresholds, parental consent, data protection, advertising limits, and enforcement across 200+ markets.